"Which class do I import to hand the agent a repo?" asks a backend engineer at a ticket-resale marketplace, whose Java file will not compile because he guessed at a package name.

For Claude Managed Agents in the Anthropic Java SDK, the type that describes a GitHub repository attached to a session is `BetaManagedAgentsGitHubRepositoryResourceParams`. It is a beta model class in the package `com.anthropic.models.beta.sessions`. Its builder takes three values: `.url(...)`, `.mountPath(...)` and `.authorizationToken(...)`.

```java
import com.anthropic.models.beta.sessions.BetaManagedAgentsGitHubRepositoryResourceParams;

var repo = BetaManagedAgentsGitHubRepositoryResourceParams.builder()
    .url("https://github.com/org/repo")
    .mountPath("/workspace/repo")
    .authorizationToken("ghp_your_github_token")
    .build();
```

The built object is a session resource, meaning something attached to one run of the agent. He passes it to `.addResource(...)` on `SessionCreateParams.builder()` and sends those params to `client.beta().sessions().create(...)`. For any Java class he cannot find, the SDK repository is the place to check, since names should not be inferred from cURL shapes or another language's SDK.